If the Claude Code footer reads `1 MCP task` while Claude is busy with something else, a Model Context Protocol (MCP) server has accepted a long job and is running it on its own. The tool call that Claude made from the main conversation already came back at the moment of acceptance, which is why Claude didn't pause. Claude Code tracks progress by checking the job's status. This is how an MCP task behaves on v2.1.304 or later, unless you have set Claude to wait for the result.